Deployment context is a question in the `cold-start-interview` skill of the `legal-builder-hub` plugin. It asks whether installed skills are just for the user (Personal), shared across the firm (Firm-internal), or embedded in a product or service shipped to others (Product-embedding). The answer is recorded in the profile under `## Sources I trust` as:

```
Deployment context: [personal | firm-internal | product-embedding]
```

It also seeds the `licenses:` list in `allowlist.yaml`, and `/legal-builder-hub:skill-installer` refuses to fetch any skill whose license is not on that list.